A nonprofit's operations manager has been handed the donor database and wants to know where Claude's guidance for writing database queries comes from before she relies on it. That guidance is the sql-queries skill, kept at `data/skills/sql-queries/SKILL.md` in Anthropic's GitHub repository anthropics/knowledge-work-plugins. The skill is part of the Data Analyst plugin, which is designed primarily for Cowork, Anthropic's agentic desktop application, and also works in Claude Code. It guides Claude to write correct, performant, readable SQL across the major data warehouse dialects, such as Snowflake, BigQuery, Databricks and PostgreSQL. The file's header names the skill and marks it `user-invocable: false`. She gets the skill by installing the whole plugin:

```
claude plugin marketplace add anthropics/knowledge-work-plugins
claude plugin install data@knowledge-work-plugins
```